**Content scanning: no on/off field in the Plugins API**

Content scanning checks the files of plugin versions, and it can be turned on or off. The Plugins API exposes no field that reports which state applies. Unless you know that scanning is off, assume a scan result other than `pass` or `warn` blocks the version. With scanning off, a scan normally blocks nothing and you can go on with the version. The stored result still matters later, because it counts from the moment someone turns scanning on.